**Readability is a fixed relationship between models**

Claude Fable 5.1 reads `thinking` blocks written by Claude Opus 5, yet Claude Opus 5 cannot read blocks written by Claude Fable 5.1. The asymmetry follows from the rule that preserved thinking applies on the Claude API: a replayed block is readable by its producing model or by one of a fixed set of other models. The test that applies this rule to every replayed block is the model check.